A `tool_result` block that contains injected instructions is kept in the Claude conversation, but its content is replaced with a short note. Deleting the block outright is wrong because the corresponding `tool_use` needs a result. After the replacement, review the tool calls made since the injected result appeared and undo whichever ones need undoing.